**Q: We already have a zero data retention arrangement with Anthropic, so Claude Opus 5.6 is automatically covered, right?**

Not automatically. Among organizations with legacy zero data retention (Legacy ZDR), only some are eligible to use Claude Opus 5.6 under that arrangement. Claude Opus 5.6 is a Covered Model, meaning it requires 30-day data retention unless your organization qualifies to use it with zero retention.

How you establish eligibility depends on whether you run a platform for your own customers, use a cloud provider, have an Anthropic account team, or have none. You follow the first of those cases that describes you.

These Legacy ZDR eligibility rules for Claude Opus 5.6 don't apply to two kinds of traffic: requests that use Enterprise Frontier Safeguards (EFS), and apps that use App Attest.